Annotations, imports and any other mention of the old beta PDF block type have to be respelled when a project adopts version 1.x of the `anthropic` Python SDK. That release dropped `anthropic.types.beta.BetaBase64PDFBlockParam`, and each leftover use of it breaks. Because the successor type is identical, swapping the name completes the edit. The name to write in its place is `anthropic.types.beta.BetaRequestDocumentBlockParam`.

```python
from anthropic.types.beta import BetaRequestDocumentBlockParam
```